Which model should handle a job whose single answer runs past 128,000 tokens? A radio drama producer faces this question. Her tool adapts a whole novel into one continuous script through batch requests on Claude Opus 4.7, and she is planning a move to Claude Opus 5.6.

Her jobs depend on extended batch output: the `output-300k-2026-03-24` beta header raises the batch `max_tokens` cap to 300,000. The header has that effect on Claude Opus 5.5, Claude Opus 5, Claude Opus 4.8, Claude Opus 4.7, Claude Opus 4.6, Claude Sonnet 5.5 and Claude Sonnet 5. Claude Opus 5.6 doesn't offer extended batch output, and a batch request above 128,000 returns an error there even with the header.

The full-novel adaptations therefore stay on Claude Opus 4.7. Shorter jobs, such as single-episode scripts that request 128,000 tokens or fewer, fit within the Claude Opus 5.6 batch limit.